Nadia works for a software vendor and is about to facilitate her first Model Context Protocol (MCP) group call, with engineers from several companies attending. The group is an informal discussion forum rather than a team shipping specification changes, so she wonders whether the project's competition rules apply to it.

They do. The MCP Antitrust Policy applies in every group meeting, with no distinction between the two group types. It covers meetings of working groups, which build concrete solutions and make binding decisions within their scope. It equally covers meetings of interest groups, which discuss problems and make non-binding decisions by rough consensus. Nadia should read the Antitrust Policy before the call and treat it as in force for this meeting and each one after it.